One agent carrying every tool and a sprawling prompt can often be split into focused specialists, such as a read-only code reviewer and a separate test writer. An agent whose context fills up with long documents can have others do the reading and report back, and an investigation spanning many sources can be divided and run in parallel. All three situations are good fits for a multiagent session in Claude Managed Agents, a beta feature where a coordinator agent delegates pieces of the job to other agents within one session.